When the generator of the Anthropic Rust SDK produces a variant, field or enum value that the code doesn't name, the library's build should not be the thing that breaks. The code treats the member like an unknown one, through the patterns `_` and `..`, and a test is what fails. CLAUDE.md in anthropics/anthropic-sdk-rust calls such a test a tripwire. Checks of the lists live in `src/helpers/tripwires/mod.rs`, or in a `tripwire_…` test next to a list that is private to its module.